**What does the MCP "OAuth Client Credentials" extension do? Does a user still have to log in once?**

OAuth Client Credentials is an official Model Context Protocol (MCP) authorization extension for machine-to-machine authentication, and it requires no user interaction. It uses the OAuth 2.0 client credentials flow. That differs from the core MCP authorization framework, in which a user interactively grants a client permission to access a server on their behalf.

The extension is specified in the modelcontextprotocol/ext-auth repository. It is never on by default: the MCP client you use must explicitly support OAuth Client Credentials, and support varies from one client to another.